`inferenceFoundryBaseUrl`, the Claude Desktop on 3P key (since version 2.110.0) for a gateway or proxy in front of Microsoft Foundry, takes the same value that you would give Claude Code as `ANTHROPIC_FOUNDRY_BASE_URL`. That value is the gateway's full base URL including any path, for example `https://llm-gateway.example.com/foundry`. The key `inferenceFoundryResource` must still be set alongside it, and the URL should point only at a gateway you run.